**Q: 503 with too-many-tunnels from the srt proxy. Meaning?**

You reached the tunnel cap. With `tlsTerminate` enabled, Anthropic Sandbox Runtime (srt) terminates at most `maxTunnels` tunnels at once, and the default is 256. Past that number, a further CONNECT is answered `503` with the header `X-Proxy-Error: too-many-tunnels`, whether or not it would have carried TLS. A deadline applies to new tunnels as well: each one must finish its TLS handshake within `handshakeTimeoutMs` of its CONNECT, 10 s by default, and a tunnel that misses this deadline is closed.